**Q: I've been writing prompts for a long time, and my guess is that asking Claude to act in my tools means spelling out the task, the place, and what I want to check first. Does Anthropic and Andela's connectors webinar teach it that way?**

Your guess matches the plan. The webinar "Connectors: put Claude to work in the tools you use every day," scheduled for December 18, 2026, listed "How to ask for action" among its topics. It was set to teach how to write a request with three parts: what to do, where to do it, and what you want to review first. Connectors, which link Claude to email, calendar, files and chat, are what let Claude take that action.